# How to talk with Claude in another language using voice mode

Voice mode, the beta feature for spoken two-way conversations with Claude, supports many languages besides English. They are available on all plans and on Claude Mobile, Claude Desktop, and the web. Support for languages other than English is in beta.

**Set the voice language**
1. Go to Settings > General.
2. Find Voice > Language.
3. Choose a language.

The app's display language is a separate setting, and changing it does not change the voice language. If you're already in a voice conversation, you can also ask Claude to switch languages.

**Hold the conversation**
1. Start voice mode by selecting the sound wave symbol.
2. Speak naturally. Claude is designed to follow natural speech patterns, so you don't need to slow down or insert artificial pauses.
3. If your question has several parts, it can help to ask them one at a time rather than all at once.
4. If Claude heads in the wrong direction, start talking. Claude will stop and listen.

**If Claude isn't recognizing your voice correctly**
1. Check the noise around you. Move to a reasonably quiet environment, or switch to push-to-talk mode, where you hold a button while speaking and release it when finished.
2. Check that microphone permissions for Claude are enabled on your device.
3. Speak clearly, at a normal pace.